The message `Your organization's default (<model>) applies on restart` in Claude Code's `/model` tells a member that their pick holds for this session and that new sessions return to the admin's choice. The `model` value in user, project, and local settings loses precedence in this mode. A new terminal session nonetheless starts on a model set by `--model`, `ANTHROPIC_MODEL`, `--settings`, or managed settings. The message appears when a Claude Enterprise admin has configured the organization default model to override user selection.